# How to cancel a dream on the Claude API with curl

These steps stop a dream, the asynchronous job in the Claude API's Dreams API (research preview) that reads a memory store and past sessions and writes a reorganized version of the store. The cancel endpoint is meant for dreams whose status is `pending` or `running`.

**1. Find the dream's ID.** The endpoint `POST /v1/dreams/{dream_id}/cancel` has a single path parameter, `dream_id`. It is a string of the form `drm_...`. Put it in a shell variable named `DREAM_ID`, and put your API key in `ANTHROPIC_API_KEY`.

**2. Choose the headers.** Three Anthropic headers are accepted, and each is optional: `anthropic-version` is a string, `anthropic-beta` is an array of beta names, and `anthropic-workspace-id` is a string. The command below sets the version to `2026-10-21` and the beta to `dreaming-2026-04-21`, and it omits the workspace header.

**3. Send an empty POST.** The dream is identified in the URL, and the request carries no body, which the command declares with `Content-Length: 0`.

```bash
curl https://api.anthropic.com/v1/dreams/$DREAM_ID/cancel \
    -X POST \
    -H 'Content-Length: 0' \
    -H 'anthropic-version: 2026-10-21' \
    -H 'anthropic-beta: dreaming-2026-04-21' \
    -H "Authorization: Bearer $ANTHROPIC_API_KEY"
```

**4. Read the result.** A 200 response contains the dream as a `BetaDream` object. Check its `status` field to see the state that the dream ended up in.